A support-tools engineer at a furniture retailer wrote a Ruby chatbot that lets Claude look up orders, and one afternoon a vague question sent it calling tools over and over. She wants a hard stop that also tells the reader the answer is unfinished. The Ruby client in the Model Context Protocol (MCP) tutorial "Build an MCP client" (docs version 2026-07-28) handles this. Its `process_query` method loops at most `MAX_TOOL_TURNS` times, set to 10. When the cap is hit, it keeps the text of Claude's last response. If that response still holds an `Anthropic::Models::ToolUseBlock`, meaning Claude asked for more tools, it appends a notice because those tools were never run:

```ruby
response.content.each do |block|
  final_text << block.text if block.is_a?(Anthropic::Models::TextBlock)
end
if response.content.any?(Anthropic::Models::ToolUseBlock)
  final_text << "[Stopped after #{MAX_TOOL_TURNS} tool-use turns]"
end
final_text.join("\n")
```

With the default cap, the notice reads "[Stopped after 10 tool-use turns]".